An HR director is thinking about letting AI run the many steps of bringing a new hire on board, and asks whether other companies have gone that far or whether she would be early.

In the survey behind the 2026 State of AI Agents Report, more than half of businesses already used AI agents to handle complex, multi-step workflows, with customer service resolution and employee onboarding given as examples. Her idea is one of the two named cases. The report attaches a caution: these workflows often involve sensitive customer data, proprietary business logic and access to internal systems. For that reason, it says trusted, secure AI technology is essential for production deployment of such workflows.